**My sandbox ping test got a reply. How do I block it?**

*Self-hosted Claude Managed Agents on k3s. One sandbox pod can ping another despite the network policies. What's the fix?*

Drop echo requests on the nodes. Run both commands on every node that hosts sandboxes, and arrange for the node to run them at each boot:

```bash
iptables -w -t mangle -I PREROUTING 1 -i veth+ -p icmp --icmp-type echo-request -j DROP
ip6tables -w -t mangle -I PREROUTING 1 -i veth+ -p ipv6-icmp --icmpv6-type echo-request -j DROP
```

Adjust the interface first. `ip link` shows the prefix of the pods' interfaces, which replaces `veth`. When those interfaces have a `master`, such as `cni0` on k3s, write the master's name in place of the whole `veth+`. Finally, repeat the pod-to-pod ping and confirm that it reports `100% packet loss`.